**Event history when reconnecting to a Managed Agents session with async tools**

The event history shows calls waiting on your client that the latest idle may omit, since with async tools a call can wait while a Claude Managed Agents session is `running`. In the Python SDK:

```python
history = [e for e in client.beta.sessions.events.list(session.id) if e.processed_at]
```

A set of handled event IDs stops a call from starting twice. A restart empties an in-memory set, and the history includes answered calls, so consult your own record first. For a recorded call, send the result once you have it. If the work was lost, send an error result stating that the outcome is unknown.